An auditor has the import dialog open in Claude Desktop and needs to let the app fetch his history from Claude for Government Web, the web app. A meeting begins shortly, and he considers starting now and finishing the browser part afterward.

He should do this step in one sitting, because it relies on a one-time code that expires after a few minutes. In the dialog, he clicks **Sign in to Claude for Government Web…**, and in the dialog that opens he clicks **Sign in**. Claude Desktop shows the code and opens a tab in his default browser. In that tab he enters the code and approves the request. If the browser asks him to sign in, he uses his work account. Then he returns to Claude Desktop, where the import continues with **Fetch export**.